An outcome-oriented session in Claude Managed Agents (beta) is one where the agent iterates toward a defined result while a grader evaluates the work against a rubric. Such a session stays usable once its final outcome evaluation is over. It can carry on as a conversational session, or it can be given a new outcome. On either path, the session retains the history of the outcome that came before.